**I'm new to Claude Managed Agents. I've made a lead agent with two subagents. Do I start a session for each one, or is there a special multiagent call?**

One ordinary session is enough, and it references only the lead agent. With the Python SDK (Managed Agents is in beta):

```python
session = client.beta.sessions.create(
    agent=lead_agent.id,
    environment_id=environment.id,
)
```

From there the lead decides when to delegate. It hands tasks as needed to the saved agents in its `subagents.predefined_agents` list, and additional threads are spawned at runtime for that work. It can also delegate to inline agents, which are unsaved agents it defines when it hands out a task. Inline agents are on by default; set `subagents.inline_agents` to `{"type": "disabled"}` if you want the lead to delegate only to the agents you listed.